One week after a customer receives bad news, the support agent should return to see how it affected them and how they feel about it. After a meeting, notes on action items go out within 24 hours, with another check when the deadline arrives. General check-ins have no fixed interval and are done as needed for ongoing issues. This schedule is part of the follow-up cadence in the `/draft-response` skill of the customer-support plugin, published in Anthropic's knowledge-work-plugins repository.